Claude Managed Agents offers the session budget as a hard stop on what a single session can spend. Its amount is written in cents, so "500" sets a $5 cap, and it is measured against the session's list cost. When spending reaches the cap, or goes a fraction past it, the session pauses and reports `stop_reason: budget_reached`. Because the pause can land slightly beyond the limit, the final spend may be a little higher than the amount that was set.